Storage, keys, and Safety Cases are covered in Anthropic's Enterprise Frontier Safeguards (EFS) pages in terms of the Claude Console, which is not where a Bedrock customer sets EFS up. Someone handling these topics, or the initial setup, for the EFS beta on Amazon Bedrock should use the AWS setup guide instead. Its address is https://docs.aws.amazon.com/bedrock/latest/userguide/anthropic-efs-enterprise-data-controls.html.